# Two ways to talk to an agent in the Claude Agent SDK

The Claude Agent SDK has two interfaces for exchanging messages in TypeScript. The first, called V1, is the `query()` function. The second, called V2, is the Session API, whose functions carry the `unstable_v2_` prefix. The `hello-world-v2` example in the anthropics/claude-agent-sdk-demos repository exists to demonstrate this second interface.

V1's `query()` is an async generator, meaning an object that yields values over time and is consumed with `for await`. It yields all of the messages, and the prompt goes in as part of the same call:

```typescript
for await (msg of query({prompt}))
```

The V2 Session API separates the two halves of that exchange. A session object has a `send()` method for delivering input and a `stream()` method for reading the messages that come back. Code awaits the first and then iterates over the second:

```typescript
await session.send()
for await (msg of session.stream())
```

The two interfaces also differ in the kind of exchange they are built around. `query()` follows a single prompt flow. The V2 Session API handles multi-turn conversations, in which the exchange goes back and forth over more than one turn.

When reading unfamiliar Agent SDK code, the loop header shows which of the two patterns is in use. A `for await` over `query({prompt})` is V1. A `for await` over `session.stream()`, preceded by an awaited `session.send()`, is the V2 Session API.